A developer returning tool outputs to Claude might be tempted to open the user message with a line such as "Here are the results." In the Claude API, that line belongs at the end, after the last `tool_result` block, because no text content may precede the results. Together with sending every result of a turn in one user message, this ordering forms the pair of formatting rules that keep parallel tool use (several tool calls in one response) working.